A flat queue was the result Sachin Malhotra reported once cutover and tuning were finished. Under the earlier design, CI job results waiting to be processed piled up most days, and the pile got larger from one week to the next, as measured by the highest count of queued events in each hour. The system in question is the redesigned test impact analysis (test selection) service at Anthropic, which picks the tests for each change. Malhotra described it in "Agentic coding is straining CI," published September 14, 2026.